**Q: I'm new to trials. If a patient just stops showing up, I assume Anthropic's clinical-trial-protocol skill counts that as withdrawing from the study. Is that how it works?**

No. The clinical-trial-protocol skill in Anthropic's anthropics/healthcare repository treats these as two different situations. Loss to follow-up (LTFU) is passive: the study team cannot contact the participant. Withdrawal is active: the participant declines. The skill's guidance for protocol subsection 7.3 states the contrast as "LTFU ≠ Withdrawal". A person who has missed visits is also not immediately classed as lost to follow-up. The skill says a participant is not considered LTFU until all contact attempts have been exhausted, so the label applies only after the team has tried to reach them and failed.